**Checklist before shipping token-triggered summaries**

*Release review tomorrow. For threshold compaction I need four lines: maturity, required header, ZDR, HIPAA.*

For threshold compaction, where the API summarizes older context once input tokens reach a set trigger:

- **Maturity:** It is in beta and available on select models only, so confirm that your model is supported on your platform.
- **Header:** Messages API requests must send the `compact-2026-01-12` beta header. In the Python SDK, pass `betas=["compact-2026-01-12"]` to `client.beta.messages.create`.
- **Zero data retention:** It is eligible, with restrictions that apply to Covered Models. Server-side compaction results are returned and round-tripped statelessly through the API response.
- **HIPAA:** It is not eligible.

Keep the last two lines separate in your review, since they have opposite answers.